August 5 was the date through which doubled usage limits were set to last, an extension Anthropic offered so that users would have room to attempt larger tasks. The extension marked the July 7, 2026 mobile and web launch of the product to which those limits applied, Claude Cowork.